**Which calculation option actually pauses Excel**

To stop ordinary formulas from recalculating after each edit while Claude for M365 carries out large formula changes, Excel has to be in Manual mode, chosen on the Formulas tab under Calculation Options. Results then update when you press F9. Another option can look like a substitute, but it leaves out only data tables and lets regular formulas recalculate after every change. That option, the one to pass over here, is named Automatic except for Data Tables.